A partner at a private equity firm likes what Claude writes in general but wants it to work from the firm's own data and follow the firm's own way of doing things. He asks what the levers are.

Anthropic's guide "Claude for the financial industry" names three building blocks that make Claude specific to a financial services firm. Connectors give Claude access to the firm's data. Skills teach it how to complete specific tasks in a repeatable way. Plugins bundle skills, subagents and connectors into installable packages for a specific job.

Each block answers a different part of his question. Missing data calls for a connector, and a task that should come out the same way each time calls for a skill. When a whole job needs several of these pieces together, a plugin packages them for installation.